**Check the sign-in method before comparing plans for Claude Code**

Someone who runs Claude Code through a cloud provider or with an Anthropic Console API key can ignore plan-by-plan feature comparisons, since those comparisons don't describe either route. Only a claude.ai account sign-in puts a session under plan-based availability, where Pro, Max, Ultra, Team, and Enterprise each have their own feature set. Even then the plan name isn't the whole answer on Enterprise: applying the HIPAA configuration to an organization switches off some features from the plan comparison.